A teammate at his previous job showed Diego how to add a local tool to the Claude desktop app. Now, as an accountant at a new firm, he opens settings with a `.mcpb` file ready and finds no place to install it.

The file is a desktop extension, a local MCP (Model Context Protocol) server packaged with MCPB (MCP Bundles) that runs on the device inside Claude Desktop. Two conditions govern installing one. First, Diego has to be signed in to claude.ai in the desktop app. Second, his organization controls access: it can turn extensions off, or limit which ones members can install. When extensions are turned off, **Extensions** doesn't appear in settings.

Diego confirms that he is signed in, then looks under **Settings > Desktop app** and for an **Extensions** row in the **Settings** menu. If it appears in neither place, his firm may have turned extensions off.